Companies that need to manage the entire software development lifecycle can do so on an AI-powered platform that spans development, deployment and security. The AI features across that platform are driven by Claude, the model family from Anthropic. The company behind the platform is GitLab, which Anthropic's customer story describes as the most comprehensive DevSecOps platform.